Clearing an attestation, or merely saving it again, counts as an edit worth noticing in Security posture, just as recording or changing one does. To see those edits when they come from an unexpected party, take the attestation activities from the Compliance API Activity Feed, remove automatic (`system_actor`) changes and users on your `allowed_user_ids` list, and alert on whatever remains. That is the sample allowlist rule:

```sql
type == "org_security_control_attestation_updated"
AND actor.type != "system_actor"
AND NOT (actor.type == "user_actor" AND actor.user_id IN allowed_user_ids)
```